Sharing a credential across child organizations does not merge their Access Transparency records. Suppose a parent-organization key is used through the Compliance API to read the beta transparency logs of children A and B. The key meets two independent append-only logs. Each is identified by a different string of the form `axt.anthropic.com/<organization UUID>`, and each needs its own retained signed statement of log contents for later comparison. That identifying string is called the origin, and the retained statement is the saved checkpoint. Log, origin and saved checkpoint all belong to the individual child organization.